**One of the file links from my MCP server vanished, and another lost its size. Is the TypeScript Agent SDK filtering them?**

Claude Code does check the values when it turns `resource_link` blocks into `SDKMcpResourceLink` entries (Agent SDK v0.3.257 or later):

```typescript
type SDKMcpResourceLink = {
  uri: string;
  name: string;
  title?: string;
  description?: string;
  mimeType?: string;
  size?: number;
  annotations?: Record<string, unknown>;
};
```

A block whose `uri` or `name` isn't a string is dropped entirely, which would explain a missing link. An optional field with the wrong type is left out while the entry survives, so a `size` sent as a string disappears. `size` should be a number of bytes, and `annotations` is the block's MCP annotations object. The optional fields appear only when the server set them.